The Results Aggregator is the stage where the branches of the Zoom plugin's example AI pipeline architecture come back together. It receives the output of three processors: speech-to-text, face/OCR detection and the NLP (natural language processing) pipeline. The aggregator collects transcripts, sentiment and action items, then passes the combined results on to storage or a dashboard. This design appears in the AI Integration guide of the partner-built Zoom plugin in Anthropic's knowledge-work-plugins repository.